**Annotated listing: a cited question about a bus notice (Python SDK, Messages API)**

The citations feature makes Claude's answer point to the document passages that support it. This request enables it for one short plain text document.

```python
client = anthropic.Anthropic()

response = client.messages.create(
    model="claude-sonnet-5-6",
    max_tokens=1024,
    messages=[
        {
            "role": "user",
            "content": [
                {
                    "type": "document",
                    "source": {
                        "type": "text",
                        "media_type": "text/plain",
                        "data": "Route 12 runs hourly. Route 40 stops at the harbor.",
                    },
                    "title": "Bus notice",
                    "context": "Posted at the central station.",
                    "citations": {"enabled": True},
                },
                {"type": "text", "text": "Which route reaches the harbor?"},
            ],
        }
    ],
)
print(response)
```

**`model`.** The listing uses `claude-sonnet-5-6`, but citations is a stable feature that every active Claude model supports. Other valid choices include `claude-fable-5-2`, `claude-mythos-5-2`, `claude-opus-5-6`, `claude-haiku-5-5`, `claude-haiku-4-5-20251001` and `claude-opus-4-5-20251101`.

**`content`.** The user message holds a list with two entries side by side: the `document` block and a `text` block that carries the question.

**`source`.** A `type` of `text` with `media_type` set to `text/plain` marks the document as plain text, and `data` holds the words themselves. The API splits this content into sentences. Citations to it come back as a range of character indices, counted from 0 with an exclusive end.

**`title` and `context`.** Both are optional. They reach the model but are never used as cited content.

**`citations`.** The switch lives on the document block rather than on the request. A second document added to this list would need the same setting, because one request cannot combine documents that have citations on with documents that have them off. Whatever the document type, only text is citable; images are not.